Simply reopening a dropped connection is not enough for a Claude Managed Agents client, since the SSE stream never replays earlier events. A safe client consolidates two inputs each time it connects or reconnects. It opens the live stream first, then fetches the session's events, removes duplicates by comparing event IDs, and only then carries on with its work. The two calls are:

```
GET /v1/sessions/{id}/events/stream
GET /v1/sessions/{id}/events
```